A construction tracker asks Claude to describe progress across 300 daily site photos. Embedding them all as base64 text makes the request body enormous and risks the 128 MB request size limit of the first-party Claude API.

The Files API fits this case. Each photo is uploaded once and referenced by the returned `file_id`, which keeps payloads small. In the Python SDK:

```python
import anthropic

client = anthropic.Anthropic()

with open("day-001.jpg", "rb") as f:
    file_upload = client.files.upload(file=("day-001.jpg", f, "image/jpeg"))

image_block = {
    "type": "image",
    "source": {"type": "file", "file_id": file_upload.id},
}
```

File references do not remove every limit. A request with many large images can still fail short of the 600-image maximum (100 for models with a 200k-token context window), so the developer downsamples the photos or cuts their file sizes before upload. On Amazon Bedrock and Claude Models on Google Cloud (Google managed), only base64-encoded image sources are available.